Three kinds of target can be reviewed from a script with Claude Code's ultrareview, a cloud code review in research preview. For a pull request on `github.com`, pass its number, as in `claude ultrareview 1234`. For a comparison with a particular base branch, pass the branch name, as in `claude ultrareview origin/main`. To compare the current branch with the default branch, give no argument; if no merge base exists, the whole repository is reviewed instead. That last form is plain `claude ultrareview`.